So that several agents follow the same person's preferences and ways of working, memories and skills can be stored in Notion. The Claude marketplace presents this as a key feature under the heading "Share one brain across agents." It is a claim from the listing for the Notion connector, which connects a Notion workspace to Claude and treats Notion as the place where those memories and skills are kept.